**Asking a quick question without sidetracking the main task**

*Midway through a refactor in the Claude Desktop Code tab, I often want to ask "wait, what does this function do?" But I don't want that tangent cluttering the conversation Claude is working from. Any option?*

Use a side chat. It's a separate place to ask Claude about the session, suited to understanding a piece of code, checking an assumption, or exploring an idea. The side chat can read everything in the main thread up to that point, so you don't have to re-explain the refactor. Claude's answers there aren't added to the main conversation automatically. Type `/btw` in the prompt box to open one, and close it when you're finished to return to the main session.